**Consistent survey briefs across HR business partners**

One engagement survey may run in Lattice, another in CultureAmp, and a third in a Google Form, yet leaders can still receive readouts that look alike. Consistency comes from HR business partners (HRBPs) working with the same anonymization rules, segment thresholds, and action-plan format. In Claude Cowork, those standards travel inside your customized version of the Human Resources plugin's /org-planning skill once you share it with teammates.